Hello World V2 is a demo in the `anthropics/claude-agent-sdk-demos` repository that gives examples of the Claude Agent SDK's V2 Session API, whose names follow the pattern `unstable_v2_*`. This API uses separate `send()` and `stream()` calls instead of a single `query()` generator. The examples also cover patterns for multi-turn conversation and session persistence. Anthropic intends the demo for local development only, not for production or use at scale.